**Q: Zoom Meeting SDK, Windows. How do I subscribe to a user's raw video, and can I read back whose it is?**

`IZoomSDKRenderer` handles both. In the Windows reference of the partner-built Zoom plugin, in Anthropic's knowledge-work-plugins repository, `subscribe(uint32_t userId, ZoomSDKRawDataType)` subscribes to video and `unSubscribe()` unsubscribes. The resolution is set with `setRawDataResolution(ZoomSDKResolution)`. All three of these methods return an `SDKError`.

Two getters read values back. `getSubscribeId()` returns the user ID as a `uint32_t`, the same type that `subscribe` takes for `userId`, and `getResolution()` returns the resolution as a `ZoomSDKResolution`. The names begin with a lowercase letter, and `unSubscribe()` has a capital S in the middle.